**Q: Can I force developers to sign in to our org from Claude Code using the Enterprise Admin Console?**

No, the Enterprise Admin Console can't require developers to sign in from Claude Code. It lets an admin turn sign-in on, but not make it mandatory. There is another route: you can require sign-in by putting a settings file on a developer's computer. That route has a cost, because the settings file stops Claude Desktop on the same computer. Anthropic listed both points in its November 20, 2026 changelog entry, when Claude Code support in the console was announced in beta.